**Code review: a shell script that looks up an RBAC Role**

The script under review calls Get RBAC Role, the beta Claude API endpoint that returns one RBAC Role by ID for Claude Enterprise organizations. The submitted request was:

```bash
curl https://api.anthropic.com/v1/organizations/rbac_roles/$RBAC_ROLE_ID \
    -H 'anthropic-version: 2026-10-21'
```

**Comment 1: the API key is missing.** The documented curl request sends the key in the `Authorization` header as a Bearer token. Please change the command to match it:

```bash
curl https://api.anthropic.com/v1/organizations/rbac_roles/$RBAC_ROLE_ID \
    -H 'anthropic-version: 2026-10-21' \
    -H "Authorization: Bearer $ANTHROPIC_API_KEY"
```

**Comment 2: the version header is fine.** For this endpoint `anthropic-version` is an optional string header. The value `2026-10-21` is the one used in the documented example, so the line can stay as written.

**Comment 3: failures are not handled yet.** The script should read `error.details.error_code` from the response body whenever the call fails. HTTP status 404 can arrive with `rbac_role_not_found`. HTTP status 400 can arrive with either `organization_type_not_supported` or `parent_organization_required`, which means that a branch on the status alone would merge two different codes into one case. Give each of the three codes its own branch.

**Comment 4: add a fallback branch.** The endpoint can also return the general HTTP errors of the Claude API, so the script needs a default path for responses that match none of the three codes.